**Q: We'd like Claude Desktop on 3P to use our own credential script, and some of our staff are on Windows. Which settings point the app at it?**

The feature you want is the credential helper, and three Connection keys in Claude Desktop on 3P (third-party) describe the script itself. `inferenceCredentialHelper` is the main one, shown in the app as Helper script. Windows has its own key, `inferenceCredentialHelperWindows`, labeled Helper script (Windows). Arguments have a dedicated key too: `inferenceCredentialHelperArgs`, labeled Helper script arguments.

Each of the three has the Admin Console badge, so it also works with an Admin Console deployment. Unless a label in a key's entry says otherwise, you can set it through an MDM profile, the local configuration file or a bootstrap server.